**Q: Threat modeling data exfiltration from an agent sandbox. If the network is `limited`, what paths out remain?**

Every host the sandbox can still reach. Claude Managed Agents (beta) grants network access in a cloud environment by host, not by operation, so an allowed host is open for sending as well as reading. The sandbox can upload to it, for example with `git push` or by publishing a package. A prompt injection, meaning instructions planted in content the agent reads, could use any reachable host to copy files out.

Keep `allowed_hosts` down to what the agent needs. If the agent keeps the `bash` tool, also set that tool's permission policy (`permission_policy`), the setting used to approve risky actions.